**Avoiding repeat uploads in Claude**

Attaching the same style guide or report at the start of each new chat becomes unnecessary once the file sits in a shared location that all related conversations can draw on. In Claude, that location is a project's knowledge base. After a document is added there, any chat opened within that project can use it with no extra step from the user. Those chats also pick up the project instructions automatically, so both the reference material and the directions for Claude's behavior carry into each conversation.